Every value pulled from a clinical note should be traceable to the exact words that state it, and every variable that was asked for should get an entry. That pair of requirements is the stated goal of the extraction stage in clinical-note-extract, a skill published in the anthropics/healthcare repository on GitHub. The stage is Step 2 (Extract): it yields one entry per schema variable, and each non-null value carries a verbatim span from the note.